International transfers are one of the GDPR (General Data Protection Regulation) obligations listed in the `compliance-check` skill of Anthropic's Legal Productivity Plugin. The skill says that appropriate safeguards must be ensured when personal data is transferred outside the EEA. As the safeguards, it names three transfer mechanisms: SCCs, adequacy decisions and BCRs. Like the rest of the skill's guidance, this is workflow assistance and not legal advice.